On the wall screen of a bakery chain's ordering hub, a developer wants fuel-gauge bars showing how much Claude API capacity is left. She already has the amount remaining; what she lacks is the full-tank number to divide it by.

Claude API responses supply that ceiling in four headers, each giving a maximum allowed within any rate limit period:

- `anthropic-ratelimit-requests-limit`: requests
- `anthropic-ratelimit-tokens-limit`: tokens
- `anthropic-ratelimit-input-tokens-limit`: input tokens
- `anthropic-ratelimit-output-tokens-limit`: output tokens

Dividing a `-remaining` header by the `-limit` header of the same group fills one bar, for instance `anthropic-ratelimit-input-tokens-remaining` over `anthropic-ratelimit-input-tokens-limit`. These limits are maximum allowed usage, not guaranteed minimums. The `tokens` group also follows whichever limit is most restrictive at the moment, so its ceiling may be a workspace's per-minute token limit.